Ninety thousand (90,000) database tables were explored by an agent in the course of a tax-loss harvesting analysis at Balyasny Asset Management. It located the mutual fund holdings data it needed and devised a weighting system of its own. Charlie Flanagan, the Chief AI Officer, reported in September 2026 that the team's review found the outcome more comprehensive than a traditional approach would have given. The agent was a BAMAgent, named for the firm's internal platform for deploying agents.